**Q: Our shared Linux server has small home quotas, and `/home` is mounted `noexec`. Will Claude Desktop's SSH remote sessions work there as it is?**

Not as it stands. Claude Desktop puts its remote server and the Claude Code engine in the SSH user's home directory, so that directory needs about 1 GB of disk space. The user must be able both to write to that space and to run programs from it.

A `noexec` mount fails the second condition. The exception is a Linux host on which you preinstall the programs: there, a `noexec` home directory can be used. That exception covers Linux hosts only. For your server, make sure each user has about 1 GB available, then either preinstall the programs or drop `noexec`.